**Architecture review: adding elicitation to a remote MCP server**

*Plan under review.* A team runs a remote Model Context Protocol (MCP) server over HTTP. It wants the server to send elicitation requests, which ask the client for more information, from any client request it handles. The plan holds an SSE (Server-Sent Events) stream open and keeps state on the server until the client answers.

*Comment 1: this is the pattern that held back adoption.* The MCP proposal SEP-2322 (Multi Round-Trip Requests, created 2026-02-03) reported that features built on server-initiated requests, including Elicitation, Sampling and ListRoots, saw very low or blocked adoption among many remote MCP servers and server-hosted clients. It attributed this to the operational complexity of supporting SSE streams and server-side state, the two things this plan relies on.

*Comment 2: confirm the deployment tolerates long connections.* Many environments cannot support long-lived connections, and SSE streams cause problems there. SEP-2322 reduces how much the HTTP transport depends on those streams, so a new design should not assume them for this purpose without checking.

*Comment 3: the approach has been replaced.* Under SEP-2322, Multi Round-Trip Requests takes the place of the earlier way of sending server-initiated requests, and the switch is a breaking change.

*Comment 4: "from any client request" is too broad.* SEP-2322 specifies a subset of client requests on which a server can send a server-initiated request. This narrowed the scope relative to the spec at the time and is a breaking change in its own right.

*Requested action.* Revise the plan against the current MCP specification and its changelog, confirming both the mechanism and the client requests that permit a server-initiated request, since SEP-2322 does not reflect changes made after it was finalized.